**Which retention policy governs Claude Models on Google Cloud (Anthropic managed): a special Google Cloud version, or the regular Claude API one? And who counts as the processor?**

It's the regular one. Claude Models on Google Cloud (Anthropic managed) follows the same data retention policy as the Claude API, and the policy's model-specific requirements come along with it. For example, Covered Models such as Claude Opus 5.6 require 30-day data retention unless your organization qualifies to use them under zero data retention.

Anthropic is the data processor for this offering. Reaching Claude through your Google Cloud project also doesn't mean that all processing happens in Google Cloud. Some supporting services process data outside it, and Anthropic's trust and safety systems are one example.